**What does the last response from a Programmatic Tool Calling agent look like?**

*I'm new to this. When Claude is finished, do I get only its answer, or also what its code printed?*

You can get both. Programmatic Tool Calling (PTC) lets Claude write code that calls your tools from inside the code execution environment. In the Claude Cookbook's PTC tutorial, published November 24, 2025 and run with `claude-sonnet-4-6`, the agent's final Claude API response had the stop reason `end_turn` and held two content blocks. The first was a Code Execution Result marked as a success (exit 0), carrying the stdout of the code Claude had written. The second was a text block with Claude's own summary, which named the three engineers who exceeded their Q3 travel budget. The code output came first and the written summary followed it.